**Q: All I have is a session ID. Which C# calls tell me what state the Managed Agents session is in and what has happened so far?**

Two calls on `client.Beta.Sessions` cover it (Claude Managed Agents is in beta). `Retrieve` returns the session, whose `Status` is its current state. `Events.List` returns the event history, which you walk with `Paginate()`.

```csharp
var status = (await client.Beta.Sessions.Retrieve(session.ID)).Status;
await foreach (var item in (await client.Beta.Sessions.Events.List(session.ID)).Paginate())
{
    if (item.Value is BetaManagedAgentsAgentCustomToolUseEvent call)
        Console.WriteLine($"{call.ID} {call.Name}");
}
```

History items carry the same `.Value` types as streamed events, so the type patterns from your stream loop, such as `BetaManagedAgentsAgentMessageEvent`, apply here too. When you do this as part of a reconnect, open the new stream first, then read the status, then the history.